**I wrote my own `SessionStore` adapter for the Claude Agent SDK. Do I have to invent a test suite for it from scratch, or is there something official?**

The Claude Agent SDK for TypeScript ships a helper for this. Version 0.3.345 added the entry point `@anthropic-ai/claude-agent-sdk/testing`, which exports `runSessionStoreConformance` for testing a `SessionStore` adapter:

```ts
import { runSessionStoreConformance } from '@anthropic-ai/claude-agent-sdk/testing';
```

It works in any test runner, so you can use it alongside whichever framework your project already has. Note that the `testing` entry point was added as alpha, and you need SDK 0.3.345 or newer for the import to resolve.